**Q: I'm scripting an audit of our Claude API keys and don't want to click through the Console. How do I find out programmatically when a key expires?**

Use the Admin API and read the `expires_at` field. That field is how you check a Claude API key's expiration by API. For background, a key's expiration is chosen when the key is created in the Claude Console, as a preset (3 hours, 1 day, 7 days, or 30 days), a custom duration, or Never. A scripted check of `expires_at` is useful for short-lived keys, because keys with a lifetime shorter than 7 days expire without Anthropic's warning email to the creator.